**`CLAUDE_CODE_DISABLE_BACKGROUND_TASKS`**

`CLAUDE_CODE_DISABLE_BACKGROUND_TASKS` is an environment variable that turns off background commands in Claude Code when it is set to `1`:

```bash
export CLAUDE_CODE_DISABLE_BACKGROUND_TASKS=1
```

Its effect goes beyond Bash commands. You also lose the `Ctrl+B` shortcut, which normally moves a running command to the background, along with other background features such as running skills in the background. Starting Claude Code in bare mode produces the same result as setting the variable.